Conversations in a home-renovation advice app stretch over dozens of turns, and the developer's workaround is to delete the oldest messages by hand. He would rather have the exchange summarized. The app is in Python and uses Claude Opus 4.6 on Amazon Bedrock's `bedrock-runtime` endpoint.

Compaction on demand, a beta named `compact-2026-09-04`, summarizes a conversation. The request uses the beta Messages method of the Anthropic Python SDK and carries the beta name plus a `compaction` parameter:

```python
from anthropic import AnthropicBedrock

client = AnthropicBedrock(aws_region="us-west-2")

response = client.beta.messages.create(
    model="global.anthropic.claude-opus-4-6-v1",
    max_tokens=16000,
    betas=["compact-2026-09-04"],
    messages=[
        {"role": "user", "content": "What comes first in a bathroom remodel?"},
        {"role": "assistant", "content": "Demolition, then plumbing."},
        {"role": "user", "content": "And after plumbing?"},
    ],
    compaction={"type": "summarize"},
)
print(f"Stop reason: {response.stop_reason}")
```

This code needs the last major SDK version before API version `2026-10-21`, installed with `pip install -U "anthropic[bedrock]<2"`.